**Q: Where's the off switch for an Enterprise Admin API key? I can't find this one in claude.ai.**

Deleting the key is how you stop it, and there are two places to look. Start in claude.ai: under **Organization settings**, open **API** (https://claude.ai/admin-settings/api-access) and check the **Keys** section. When the key isn't in that list, as in your case, go to the API keys page of admin.claude.com (https://admin.claude.com/api-keys) and delete it there.

Signing out the person who made the key is no substitute. The beta Claude Enterprise endpoint `POST /v1/organizations/users/{user_id}/sign_out` leaves API keys working, Admin API keys created by that person included.